The iOS Lifecycle Workflow page belongs to the Video SDK skill of the Zoom plugin, a partner-built Claude plugin in Anthropic's knowledge-work-plugins GitHub repository. It charts the life of a Zoom Video SDK iOS app as a flowchart of seven stages: request token, SDK init, register delegates, join session, start/stop local media, render remote state from events, and leave and cleanup. Each stage leads directly to the next, with no branches. Beneath the flowchart, the page gives a six-step operational sequence for the same lifecycle.